# What goes to the terminal and what goes to disk in the computer-use quickstart

A run of the claude-quickstarts computer-use-best-practices agent produces output in two places. On screen, the terminal shows turn headers, deltas, usage and banners, and that output comes from `computer_use/render.py`. On disk, the run leaves a transcript and images, and it gets its own scratch directory. The module responsible for these stored files and the per-run scratch directory is `computer_use/trajectory.py`.